Hannah administers the workplace tools at a mid-sized software company. The operations team has asked her to add an AI teammate to their incident channel, and she wants to know whether to plan an afternoon or a multi-week project, and what she will be able to govern.

According to Anthropic's description of its webinar "Claude Tag on-call", Claude Tag, which is Claude in Slack as a teammate, is set up from settings and can be set up in one sitting. The agenda for the session, scheduled for Oct 15, 2026, ended with a walkthrough of setup from settings "so you can do the same on your own channel the next day." The listed topics also included what admins control, the part that concerns Hannah's role directly. The description adds that people approve every action Claude Tag takes.